`max_content_tokens` caps the fetched text that `web_fetch` brings into context, and `user_location` gives `web_search` an approximate location. In a multiagent Claude Managed Agents session, neither is merged across agents the way domain lists are. A thread gets one value through fallback: the agent's own setting if it has one, otherwise its caller's, otherwise the coordinator's. A roster agent with this entry uses 50000 whatever the agents above it set:

```json
{
  "type": "web_fetch",
  "name": "web_fetch",
  "enabled": true,
  "max_content_tokens": 50000
}
```